**"@Claude what can you access from this channel?"**

This question is a way for a private channel member to check Claude Tag's access before running a sensitive task. The member posts it in the channel where the work will happen:

```
@Claude what can you access from this channel?
```

It fits between two other steps: adding Claude with `/invite @Claude` if it is not already a member, and then running the task itself.